"Accept the terms on Claude Platform on AWS" and "Accept the terms on Claude Models on Google Cloud (Anthropic managed)" are two separate sets of instructions for accepting the Enterprise Frontier Safeguards (EFS) terms. Each applies to the platform in its title. Both come after the same first move: an admin opens the Verification Portal from the Claude Console's Grants or Programs page, then follows the set that matches the platform the company uses.